A nonprofit's volunteer coordinator files a ticket: the `#spring-gala` channel should leave Claude Tag, but it still has two plugins, a skill and three channel managers. She asks the developer whether someone has to strip those out by hand first.

No such step is needed. In the Claude Tag API (beta, for Claude Enterprise organizations only), a channel's plugins, skills and channel managers don't stop a removal request.

The developer should check other things. Claude usually has to be off, or the request returns `400` with `slack_channel_enabled`; the exception is an organization with a restricted compliance configuration, such as zero data retention, whose request succeeds with Claude on. A group direct message returns `400` with no `error_code`, as does a channel with certain owner-managed settings such as a restricted runner pool. A `503` means the API couldn't read the settings it needed, and the request should be resent.